For a newsroom's fact-checking desk, an engineer sketches a design in which Claude Fable 5 hands web searches to a second model, hoping to save money on claims that are difficult to trace. This design is called an orchestrator, and Anthropic's measurements point against it for hard browsing work.

On the full, harder BrowseComp set, a benchmark for browsing agents, Claude Fable 5 alone reached the accuracy of the orchestrator configuration measured on that set at 22% to 30% lower cost. The saving from delegation appeared on a different slice: 10 routine problems that the model already solved reliably, where a Claude Fable 5 orchestrator with one Claude Sonnet 5 worker cost about half as much on average.

The engineer should start with Claude Fable 5 alone for the difficult claims and consider delegation only for routine lookups with occasional costly runs.